A validation helper in a tattoo studio's booking assistant discards any tool entry without an `input_schema`. It runs only on follow-up requests, and since it was added, Claude's appointment-counting script never picks up after asking for data.

The helper removes the code execution tool, whose entry has just a type and a name. With programmatic tool calling on the Claude API, Claude's script calls the studio's tools from a code execution container, and the paused code can resume only if this tool is still present on the continuation:

```json
{"type": "code_execution_20260120", "name": "code_execution"}
```

The fix is to skip the filter and resend the original request's `tools` array unchanged. That means the code execution tool (version `code_execution_20260120` or later is required) and each custom tool with its `allowed_callers` field, which specifies the contexts that can call it.